A credit analyst at a regional bank has been asked to assess a company she has never covered. She can't say in advance which datasets she will need, because each answer is likely to change her next question. A fixed list of lookups would not suit the job.

S&P Global - Adaptive Retrieval, a plugin in the Claude marketplace, is aimed at this kind of work. Its tagline is "Flexible data access for complex workflows," and its listing says it is designed for open-ended, complex workflows "where the data path isn't predefined." In other words, the route from question to data does not have to be mapped out before the work begins.

To get it, she opens the plugin's marketplace page and selects "Add to Claude." She then submits her question as a natural language query, and the system routes it dynamically across S&P Global data sources.